**Q: I've built a few LLM pipelines. Does Dolly hand each whole task to Claude in one giant prompt, as I'd expect?**

No, Dolly splits complex tasks into stages. According to Anthropic's case study, the education company built a custom Amazon Web Services (AWS) Step Functions workflow to manage multi-stage prompting with Claude, with Amazon Bedrock handling model inference. Dolly CTO Owen Morgan described the design: "We break complex tasks into focused steps, each handled by a separate Claude prompt." He said this approach improves output quality and makes Dolly's system easier to maintain.